**Q: Setting up a Sentry token for an integration. Can its permissions be limited, and what are they called?**

Sentry organization auth tokens can be scoped to specific permission sets. The sentry-api skill's reference in Anthropic's claude-tag-plugins repository names these as common scopes:

- `org:read`
- `project:read` and `project:write`
- `event:read` and `event:write`
- `member:read`
- `alerts:read` and `alerts:write`

Projects, events and alerts each appear there with a read and a write scope, while the organization and members appear with read only. These eight are described as common scopes, not as a complete list. The token is sent with every request to `${SENTRY_URL}/api/0/` in this header:

```
Authorization: Bearer ${SENTRY_TOKEN}
```